**The prerequisite for submitting an MCP group charter**

Before an author copies the charter template, fills it in and opens a pull request for a Model Context Protocol (MCP) working group or interest group, one condition has to be met: the group must already be sponsored. This holds for both kinds of group. Someone with an idea for a new group therefore starts with sponsorship, which is handled under MCP's "Forming a group" process, and submits the charter afterward.